**Can't adopt `ant apply` yet. What's the right way to do it in code?**

*Rust SDK, Claude Managed Agents. For now the agent and environment have to come from our own program.*

Put both create calls in a setup step, apart from the code that handles each run, and save the IDs that come back:

```rust
// setup step
let environment_id = client.beta().environments().create(env_params).await?.id;
let agent_id = client.beta().agents().create(agent_params).await?.id;
// store both IDs for later runs
```

Here `env_params` is an `EnvironmentCreateParams` and `agent_params` is an `AgentCreateParams`. Later runs load the stored IDs and reuse them, since agents are persistent. Treat this as the fallback: the recommended route for this beta feature is still version-controlled definition files synced with `ant apply`.